**Tool-change blocks: headers and models**

`tool_addition` and `tool_removal` blocks alter which tools a Claude API conversation has, while preserving the prompt cache that an edit to the top-level tool definitions would invalidate across tools, system and messages. The blocks are in beta, and either of two headers enables them: `mid-conversation-tool-changes-2026-07-01` or `inline-tools-2026-09-15`. They work on Claude Opus 4.8, 5, 5.5 and 5.6, Claude Fable 5, 5.1 and 5.2, Claude Mythos 5, 5.1 and 5.2, Claude Sonnet 5.5 and 5.6, and Claude Haiku 5.5. Claude Sonnet 5 is excluded.